Staying inside Claude instead of moving over to the DealCentre web app is the benefit that one Claude marketplace listing claims for dealmakers. By its account, the tools it offers work together so that an active M&A data room can be queried, monitored and driven from Claude. The listing making that claim is for the Intralinks DealCentre AI MCP server.